# Choosing where Claude Tag identity token rules are enforced

Federated agent access lets Claude Tag reach your systems with a signed identity token in place of a stored credential. The kind of destination decides where you pin the token's values and which audience (`aud`) to expect.

| Destination | How it handles the token | `aud` |
| :- | :- | :- |
| A gateway you run | Verifies the token itself | The HTTPS address you registered, such as `https://gateway.example.com` |
| An AWS role | Pins values in the role's trust policy | `sts.amazonaws.com` |
| A Google Cloud identity | Pins values in an attribute condition | The workload identity provider's full resource name |
| An authorization server | Accepts the token as a JWT bearer grant | The issuer identifier you entered, or the token endpoint URL if you left it empty |

A gateway receives the token in the `Authorization: Bearer` header. The other three receive it in a token exchange and return a credential of their own.

**The rule every destination needs.** One issuer serves all Claude Tag organizations, and all of their AWS tokens share one audience, so each destination must check the subject. Pin the full `sub` values of your agents when your use case allows. Otherwise require your organization's **Subject prefix** at the start of `sub`, or pin `iss` together with `tenant`, which holds your organization ID. An AWS trust policy matches only `sub` and `aud`, while a Google Cloud attribute condition can read `sub` or `tenant`.

**If you choose a gateway.** Anthropic's sample at `https://github.com/anthropics/claude-tag-wif-gateway-sample` is written in Python. It verifies the token, pins subjects exactly or by organization, and comes with offline tests.